Ledger data at Marcus's company lives in Snowflake, and as the data engineer supporting finance he wants to know whether Anthropic's finance plugin is ready to reach it or whether something is still missing.

Something is missing. For its data warehouse category, written `~~data warehouse` in plugin files, the finance plugin in Anthropic's `knowledge-work-plugins` GitHub repository lists three included MCP servers, the servers that connect the plugin to tools: Snowflake, Databricks and BigQuery. Snowflake and Databricks carry an asterisk that marks each as a placeholder whose MCP URL is not yet configured. BigQuery has no such mark. Redshift and PostgreSQL are listed as other options rather than included servers. Marcus should therefore treat the Snowflake entry as present but without a URL, and a colleague whose data sits in Databricks would face the same gap.